**Before any real job starts, I'd like Claude to look around the machine and get the environment ready. What sort of commands fit?**

Inspection and setup are good uses of the Claude bash tool, which lets Claude request shell commands that your application runs. Three common ones:

```bash
wc -l *.csv && ls -lh *.csv
df -h && free -m
export PATH=$PATH:/new/path && echo $PATH
```

The first counts lines in the CSV files and lists them, the second checks disk and memory, and the third extends the search path and prints it. The `PATH` change carries over to later commands as long as your application keeps the same bash process alive, since environment variables and the working directory persist within a session.